**sec-default: default seat in Claude Code**

`sec-default` is a mod built into Claude Code, meaning a plugin whose behaviour lives in a hooks module. The Claude Code CLI seats it first in the prepend tier, the organization's tier above the user tier that holds a person's installed plugins. This happens wherever hooks modules load on a machine with managed settings or a `managed-mcp.json`, for a Team or Enterprise organization, or wherever the HIPAA mod is on, in which case `sec-default` sits right behind that mod. The default applies unless managed settings define `prependPlugins`.